An IT director hears that colleagues in other departments want to build their own apps with AI. His first question is whether anyone can see what happens during the build or whether a finished app simply appears. Spring.new's platform, which uses Claude on Google Cloud's Vertex AI to create custom applications from natural language prompts, has transparency features that show each development step. Anthropic's customer story says these features build user confidence. It also describes the visibility as crucial for enterprise adoption, because it allows organizations to maintain security standards while empowering business users. On Spring.new, then, the director's colleagues would see the steps of development as their applications are built.